clinical-note-extract, a skill in Anthropic's anthropics/healthcare repository, directs Claude to read the full clinical note once during extraction. Section headers such as HPI, PMH, Medications and Assessment/Plan are noted along the way and become hints for the `location` field, which records where a value was found. For a very long note that Claude cannot hold reliably, the skill says to report this in the output `flags` and work section by section. Silently processing only part of the note is never allowed.